**Q: Does modernize-verify use git to confirm nobody changed the legacy code? And will it tick off my plan's open questions once things pass?**

Neither. In the Code Modernization plugin's `modernize-verify` command, the proof pack (the script-built record that gives each module its verdict) checks by itself that `legacy/` is untouched, but it does so by comparing file times against `PREFLIGHT.md`. No version-control tool is run.

The pack also lists the brief's unticked §7 questions and exit criteria. Deciding those belongs to a person, so the command tells Claude never to tick one.